**Decision guide: does the Unstructured Foundation plugin match the job?**

Someone browsing plugins in the Claude marketplace on claude.com can check Unstructured Foundation against their needs by comparing each need with what its listing names. The listing says that the plugin "Provides MCP access to source setup, processing status, document search, and document retrieval." MCP stands for Model Context Protocol, and it is the route by which all four capabilities are offered.

*If the need is to connect a source,* the relevant capability is source setup. Connecting sources is one of the two things that the listing says users do with Unstructured Foundation.

*When the question is about the state of processing,* processing status is the capability that applies.

*For finding something among processed documents,* the match is document search. Searching processed documents is the second use that the listing gives for the plugin.

*Where a document has to be fetched,* the listing names document retrieval as a fourth capability, alongside search.

Consider a user who wants to connect a source, check on its processing, look for a document and then retrieve it. Each of those four needs lines up with one of the four capabilities in the Unstructured Foundation listing, which is published at claude.com/marketplace/plugins/unstructured-foundation.